**I'm an acquisitions analyst and spend days cross-checking deal files. What kinds of checks does CREparser Deal Review actually run on the core documents?**

Its Claude marketplace listing names four for the main deal documents. On a rent roll, CREparser Deal Review ties each unit out against its lease. On a T12 operating statement, it checks the totals and the NOI (net operating income) month by month. For an offering memorandum, it tests the claims made there against the property's own documents. And for a loan, it produces an abstract of the terms, reserves and deadlines. Each figure in these reviews links, per the listing, to the highlighted passage or spreadsheet cells behind it.